**Where to find guidance on participants who haven't authorized a Zoom App**

A developer building a Zoom App has to handle unauthenticated meeting participants, people who reach the app without having authorized it. Guidance for that case is published in Anthropic's `knowledge-work-plugins` GitHub repository. Under the `partner-built` folder is the Zoom plugin for Claude, and among its skills is one called `zoom-apps-sdk`. That skill's `examples` directory holds the relevant page, `guest-mode.md`, which is titled Guest Mode.